# Worked example: Rakuten's seven-hour test of Claude Code on vLLM

Anthropic's customer case study on Rakuten describes one experiment as an inflection point in the company's choice of a coding tool.

**Setting.** Rakuten, a Japanese technology company, runs more than 70 businesses across e-commerce, travel, fintech, digital content and communications. Thousands of its developers build for millions of customers, and the company uses Claude Code to automate coding work and bring features to market sooner.

**Problem.** When Rakuten evaluated existing AI coding tools, it found a consistent weakness: most required constant human guidance and couldn't navigate complex, multi-language codebases. The case study says Claude Code solved both issues.

**Task.** Kenta Naruse, a Machine Learning Engineer at Rakuten, asked Claude Code to implement a specific activation vector extraction method in vLLM. vLLM is an open-source library with 12.5 million lines of code in multiple programming languages.

**Run.** Claude Code finished the entire job in seven hours of autonomous work, in a single run. "I didn't write any code during those seven hours," Naruse recalled. "I just provided occasional guidance."

**Check.** The implementation was compared with the reference method and achieved 99.9% numerical accuracy.

**Reading the result.** The test touched both weaknesses from the evaluation. The codebase was large and written in several languages, and the human input was occasional instead of constant.

**Consequence.** Two things together convinced Rakuten's leadership that Claude Code could transform its development process, according to the case study: this result, and Anthropic's commitment to responsible AI, which aligned with Rakuten's values.